**Code that survives new result values**

New values can appear in Security posture results from the Claude Compliance API, so a parser needs a fallback. The rule has two parts: an unfamiliar reason is counted under the result that comes with it, and an unfamiliar result never counts as Passed. In Python, with `response` as the parsed JSON body:

```python
passed = [c for c in response["controls"] if c["rating"] == "passed"]
```

This test ignores the reason field, `status`, and accepts only one value of the result field, `rating`. It works because every `status` maps to a single `rating`: currently `passed`, `failed`, `not_attested` or `descriptive`.